# Server-managed settings in Claude Desktop on 3P with the Claude API

When Claude Desktop on 3P (third-party inference) has `inferenceProvider` set to `anthropic`, it authenticates with one of three credentials: a Claude Console sign-in, a static API key in `inferenceAnthropicApiKey`, or a credential helper named in `inferenceCredentialHelper`. If neither a key nor a helper is configured, **Sign in with Claude Console** is shown to each user at first launch. Whichever credential is in use, the organization that owns it determines whose Claude Code server-managed settings the app asks Anthropic for.

**Code sessions.** A Code session requests from Anthropic the Claude Code server-managed settings of the organization that owns the credential.

**Tasks and chats in the Claude tab.** Beginning with Claude Desktop 20.24353.0, starting a task or chat in the Claude tab can also trigger a request for those settings. Their effect on tasks and chats is narrow:

| Part of the server-managed settings | Effect on tasks and chats |
|---|---|
| Permission rules | Don't apply |
| Hooks | Don't apply |
| Some `env` variables that reduce Claude Code's telemetry to Anthropic | Followed by new tasks and chats once the app has the settings |

An administrator therefore can't count on a permission rule or hook in server-managed settings to govern work in the Claude tab.

The `env` behavior has a visible side effect on reporting. If the settings have `DISABLE_TELEMETRY` set to `1`, tasks and chats started after the app obtains the settings are left out of the organization's Claude Code metrics in Claude Console.